**Library questions that bring in current documentation**

Authentication setup in Next.js 15, examples of React Server Components, and the Prisma syntax for relations are three topics that a developer might raise in Claude Code. They are also the illustrations chosen by one plugin's README to show how it is used: asking about a library is enough, because the plugin operates automatically on such questions. That plugin, a third-party entry in Anthropic's claude-plugins-official repository maintained by Upstash, is Context7.